Picture a request packed with images and sent to Claude Opus 4.6 through Claude Models on Google Cloud (Google managed). As a Claude 4.6 model it has a 1M-token context window, as do later models and Claude Mythos Preview, while the remaining Claude models have 200k tokens. The request might still be too big before it fills that window, and the same goes for large documents. The other constraint is Agent Platform's request payload limit of 30 MB.